**Whose budget do these numbers describe?**

A throttling routine that reads the remaining request count from Claude Compliance API responses normally sees the budget shared under the parent organization. Treat two sources with care: Security posture responses and remote session list responses for `order_by=updated_at` can describe a limit specific to that request. Nothing is reported until the key has authenticated. After that, the per-minute budget arrives in `anthropic-ratelimit-requests-limit`, the unused part of the window in `anthropic-ratelimit-requests-remaining`, and the time of full restoration in `anthropic-ratelimit-requests-reset`.